**Capturing exactly what was sent to the API and what came back**

Ravi is investigating an odd result in a long Claude Code session and has considered building a proxy to record the traffic.

Claude Code's OpenTelemetry export can do this with `OTEL_LOG_RAW_API_BODIES`, which is disabled by default. It emits the full Anthropic Messages API request and response JSON as `api_request_body` and `api_response_body` log events. The value `1` puts bodies inline, truncated at the content limit (60 KB by default). The value `file:<dir>` writes untruncated bodies to disk, with a `body_ref` pointer in the event. Ravi needs complete bodies, so he picks a directory:

```bash
export CLAUDE_CODE_ENABLE_TELEMETRY=1
export OTEL_LOGS_EXPORTER=otlp
export OTEL_LOG_RAW_API_BODIES=file:/tmp/claude-bodies
```

Bodies can include the entire conversation history. Enabling the variable implies consent to everything that `OTEL_LOG_USER_PROMPTS`, `OTEL_LOG_TOOL_DETAILS` and `OTEL_LOG_TOOL_CONTENT` would reveal.